A doctoral student studying an inherited condition has a shortlist of genes. Before committing a thesis chapter to one of them, he wants to know how many people in a large sequenced population are carriers, which disease-causing variants turn up, and whether his genes appear on curated gene panels.

All three questions fall within what the Helix GenoSphere plugin for Claude offers. Its Claude marketplace listing says that users can query gene-level carrier counts and pathogenic variants, and can determine target genes on curated panels. The answers draw on Helix GenoSphere™, described in the listing as a growing research dataset of more than 500,000 exome-sequenced participants.

He adds the plugin with the listing's "Add to Claude" button and queries without writing SQL. Among the plugin's tools are `get_variant_frequency` and `check_gene_availability`. One condition affects rare findings: responses are aggregated, and small groups are suppressed.